**Pointing Claude Code at a Microsoft Foundry resource: URL or name**

A full address such as `https://my-resource.services.ai.azure.com/anthropic` goes in `ANTHROPIC_FOUNDRY_BASE_URL` when Claude Code is set up for Microsoft Foundry. A bare resource name such as `my-resource` goes in `ANTHROPIC_FOUNDRY_RESOURCE`. Either one identifies the resource, and the name variable becomes required if no base URL is given. Putting a URL or host name into the name variable does not work, because Claude Code refuses it.

```json
{
  "env": {
    "ANTHROPIC_FOUNDRY_BASE_URL": "https://my-resource.services.ai.azure.com/anthropic"
  }
}
```